Mechanics at a bicycle shop dictate repair notes, and a tool built on the Claude API turns them into a message printed on the customer's receipt. The receipts keep showing pound signs and asterisks. The developer keeps the prompt in the team wiki, where it has headings, bold warnings and nested bullets.

That layout is a possible cause. With current Claude models, a prompt's formatting might influence the formatting of the reply, and removing Markdown from the prompt can reduce the Markdown in the output. The technique is to match the prompt's style to the output wanted.

Instead of this:

```text
## Rules
- **Be friendly**
- List the repairs
```

the developer can write plain sentences:

```text
Write a friendly note to the customer that describes the repairs we made.
```

The effect is possible rather than guaranteed, so explicit formatting guidance remains available when more control is needed.